Letting an agent's web tools read a site also opens that site to its sandbox when a Claude Managed Agents (beta) cloud environment uses `limited` networking, because one list governs both. The list filters `web_search` results by host and makes `web_fetch` return an error result for hosts it does not match, even though both tools execute on Anthropic's servers. With no hosts on it, the tools return no pages or results, and enabling `allow_package_managers` or `allow_mcp_servers` does not change that. The list is `allowed_hosts`.